**Version pins for MCP reference servers**

A version pin is an exact package version written into the command that runs a Model Context Protocol (MCP) reference server. Always specify one, whether using `npx`, `uvx` or `pip`:

```bash
npx -y @modelcontextprotocol/server-memory@2.2.2
uvx mcp-server-git@2026.11.27
pip install mcp-server-git==2026.11.27
```

The package's npm or PyPI page gives the current version. When a security fix is released, update the pin. A pin has a limit: it does not cover the package's dependencies.